A comment, in claude.ai Security posture, is the stored answer to a question that the page can ask when someone saves an attestation (a person's statement about a security control). The page sometimes makes the answer mandatory. A comment holds up to 2,000 characters. The Compliance API offers no way to retrieve it: the current-results endpoint returns no comments, and an Activity Feed activity neither includes the comment nor shows that one exists.